Dmitri owns a garden center where staff count bags of soil and seed by hand and write the totals on a clipboard. He assumes that software help with reordering is closed to him until he connects an online store.

It is not, under the inventory-planner skill in Anthropic's Small Business plugin. The skill prefers Shopify as its source for sales and inventory levels, and Square and NetSuite work the same way. It also has a fully supported fallback: a CSV (spreadsheet-style file) of sales history plus a stock-on-hand count. These can arrive as two files or as one file holding both.

That path needs zero connectors and gives the same output. The skill notes that many businesses count on a clipboard and treats such a count as a legitimate input, so Dmitri can supply his sales history and his staff's count.